# Sorting exercise for copy editors: seven Claude button labels

A copy editor receives seven labels in shuffled order for an app that uses Claude Platform OAuth (beta). The job is to assign each one to the sign-in button, used for signing in with Claude, or to the Linked billing button.

1. Link your Claude identity
2. Continue with Claude
3. Link your Claude organization
4. Sign up with Claude
5. Link your Claude account
6. Log in with Claude
7. Sign in with Claude

**First pass: the endings.** Labels 2, 4, 6 and 7 close with the words "with Claude". All four are listed for the sign-in button.

**Second pass: the "Link your Claude" group.** Labels 1, 3 and 5 open the same way, and their last word decides the match. "Identity" and "account" place labels 1 and 5 with the sign-in button, and neither is listed for Linked billing. "Organization" places label 3 with the Linked billing button, and it does not appear in the sign-in list.

**Result.** Six labels go to sign-in: four that end in "with Claude" and two that begin with "Link your Claude". A developer may put any of the six on the sign-in button. The remaining label, "Link your Claude organization", is the Linked billing phrase.

**Applying a choice.** Both buttons look alike, so the label and the link target are what tell Anthropic's two samples apart. The sign-in sample pairs "Sign in with Claude" with the `href` `/auth/claude`, an example of the developer's route that starts the sign-in. The billing sample pairs "Link your Claude organization" with `/claude/billing/link`, an example of the developer's route that starts the approval.